`misconception-miner` is included in the Oak National Academy plugin for Claude. Given a topic, it surfaces the known pupil misconceptions for that topic, drawing them from Oak's misconception graph. Every misconception that it returns is paired with an account of how the error shows up and with a concrete teacher response, according to its description in the Claude marketplace.